**Q: I manage an engineering org and keep hearing about Claude Code for Enterprise. What does it do, and who controls it?**

Claude Code for Enterprise is Anthropic's coding agent offering for organizations. Developers describe a feature in natural language, and Claude Code builds it: it writes the code, creates tests and opens pull requests. Because it reads the entire codebase, it also helps make legacy migrations and cross-file debugging easier to manage. Your admins set the baseline permissions that bound what it can do. Developers can add rules of their own, but the managed rules, meaning those set centrally by admins, take precedence over the ones developers add.